A legal operations manager is planning periodic upkeep for her team's tools and asks which parts of the privacy plugin's configuration are likely to need revisiting.

For the privacy-legal plugin in Anthropic's claude-for-legal repository, the configuration is the practice profile written during setup. According to the plugin's cold-start-interview skill, people adjust three of its sections most, each for its own reason:

- **The DPA playbook**, which holds positions on data processing agreements, changes as the team negotiates more and hardens its positions.
- **The regulatory footprint**, the list of regulations that apply, changes as the company enters new markets.
- **The DSAR response timing and systems list**, used for data subject access requests, changes as the data landscape changes.

Claude is told to name these three in its closing note after setup, along with the reminder that anything the user answered can be changed.